**We still run Claude Sonnet 4.5 on a cloud platform. Each time the user types a follow-up, earlier reasoning seems gone. Bug?**

That's the model's default. Claude Sonnet 4.5, Claude Opus 4.1, Claude Opus 4 and Claude Sonnet 4, on platforms that still serve them, keep only the thinking of the turn in progress. Claude Haiku 4.5 does the same.

On these models, earlier thinking blocks are stripped once you send a user message that isn't a tool result, and a typed follow-up is such a message. Tool results don't trigger the strip, so thinking stays through a tool loop. Stripped blocks use no context window and aren't billed, but cached messages miss from the first removed block. Thinking block clearing lets you change this default.